The test file for a fitness-coaching chatbot on the Claude API passes its automated duplicate and schema checks. Still, the developer wonders whether the questions are any good, and he has only ever read the first ten rows.

He needs tier 2 of an eval case-set audit, the close read of a sample from the eval's scored test cases. He draws twenty to fifty cases. If the cases have a `tags[0]` field, he stratifies the draw across its values so that each group is represented; otherwise he samples uniformly at random. He then applies the per-case checks to that sample, such as whether the success criteria are unambiguous. If a tool does this pass for him, he should still read a handful of raw cases himself, because human eyes catch things that no checklist does.